**We set up Linked billing, but we want to cover some of a customer's Claude requests ourselves, like a free trial. Do I just drop the customer header?**

Keep the header. Linked billing, a beta feature of Claude Platform OAuth apps, lets you (the operator) choose per Claude API request whether you or your customer's Claude organization pays. When you pay, the request still goes out as your operator service account and still carries the customer's user profile ID in `anthropic-user-profile-id`, which makes it count in that profile's usage. The payer is chosen in the request body, in one of two ways: omit `billing_policy` entirely, or include it with `bill_to` set to `"self"`. Either puts the cost on you, unless Anthropic has limited your organization to billing customers.